**Our support team doesn't need the whole model list, and I'd like to keep them off the top effort levels too. Can I trim this for one team in Claude Enterprise without affecting everyone else?**

Yes, provided the team is on a Custom role, because role-level limits apply only to Custom roles. Give that custom role a subset of models, and its members see only those in the model picker. Haiku models are the exception: they always remain available and can't be turned off. On the same role, you can cap the highest effort level that members can pick on each model. Effort is how much work the model puts into a response, and higher effort costs more tokens. Members on built-in roles aren't covered by these per-role limits.